# The Research Desk: A Study in Fan-Out and Fan-In

The Research Desk is a hands-on workshop for Claude Managed Agents, kept in the `research-desk/` directory of the GitHub repository anthropics/cwc-workshops. That repository collects materials from Anthropic-run Code with Claude workshops. Participants build an equity research desk that reads SEC filings with the `edgartools` library and sits behind a self-hosted web console. The code is workshop sample code: it is not maintained and does not accept contributions.

The desk is organized like a small team. The user chats with an agent called the head of research. To staff the desk, the head dispatches one filing analyst agent per ticker by calling a custom tool, and the app's own server fulfils that call. Each analyst delegates to sub-agent specialists, is graded by an outcome rubric, and writes what it learned into a shared memory store that persists. A scheduled deployment turns the desk into a standing weekly memo.

According to the workshop's README, the point of the exercise is the fan-out/fan-in shape of long-running agent systems. Work fans out into many sessions, and what those sessions learn fans back in to one durable body of knowledge. A long-lived server orchestrates the whole arrangement and holds the credential. Since that server runs the fan-out, the README says it keeps running with the user's laptop lid closed.

The application is written in Next.js and TypeScript. The only Python anywhere in the system is `edgartools`, and it runs inside the agents' sandbox.